**A memory store's life, as seen in its timestamps**

The `anthropic_beta_bedrock_memory_stores` data source of the Anthropic Terraform provider (public beta) returns a list called `items`. Each entry has the read-only attributes `archived_at`, `created_at`, `created_by_me`, `id`, the human-readable `name`, `resource_arn` and `updated_at`. Three of these are timestamps, and they record the stages of a store's life.

**Creation.** The moment the store was created is held in `created_at`. Two optional String arguments filter on creation time: `created_at_gte` keeps only stores created at or after a given time, with that time included, and `created_at_lte` keeps only stores created at or before a given time.

**Change.** The `updated_at` attribute tells when the store was last changed. For as long as the store has not been archived, `archived_at` is null.

**Archiving.** Once the store has been archived, `archived_at` gives the time at which that happened. Archiving sets `updated_at` too, but it does so the first time only.

**After archiving.** An archived store no longer appears in the data source's default results, because the optional Boolean argument `include_archived` defaults to false. To see archived stores and read their timestamps, set it to true:

```hcl
data "anthropic_beta_bedrock_memory_stores" "with_archived" {
  include_archived = true
}
```